**Telling manual from automatic compaction in a Python Agent SDK hook**

A hook callback that treats a manual compaction differently from an automatic one compares the `trigger` key against `"manual"` and `"auto"`, its only two values. Any custom instructions for the compaction sit in `custom_instructions`, typed `str | None`, so the code should allow for `None`. In the Claude Agent SDK for Python, these keys arrive with the `PreCompact` hook event, whose input type is named `PreCompactHookInput`.

```python
async def before_compact(input_data, tool_use_id, context):
    if input_data["trigger"] == "auto":
        print("Automatic compaction")
    if input_data["custom_instructions"] is not None:
        print(input_data["custom_instructions"])
    return {}
```